**When the Notion API can't represent or create a block**

Some templates, buttons and AI blocks in Notion have no representation in the API. A read-only placeholder stands in for them, and its type is `unsupported`. A different limit affects another block, one that carries a `{url}` payload: it can be read, but the API offers no way to create it. That block type, according to the reference in Anthropic's notion-api skill in the claude-tag-plugins repository, is `link_preview`.